**Q: New to all this, sorry. People keep mentioning a "system card" for Claude Opus 5.6. Is that another name for the system prompt?**

They are two different things. The system card is a document on anthropic.com that records the safety evaluations and the deployment decisions for Claude Opus 5.6 (`claude-opus-5-6`). You can read it at this address:

```text
https://www.anthropic.com/document/claude-opus-5-6-sonnet-5-6-system-card
```

The system prompt is the set of instructions that Claude Opus 5.6 runs with on claude.ai and in the Claude apps, and Anthropic publishes it in the Claude Platform release notes. If your question is how Anthropic evaluated the model for safety or what it decided about deploying it, the system card is the document you want. The launch announcement is a third, separate post on anthropic.com.